Using agentic AI to transform its operations is the effort in which, according to Anthropic's webinar page, the manager of the world's largest sovereign wealth fund is a pioneer. That manager is Norges Bank Investment Management, known as NBIM. The claim is Anthropic's own characterization, made while introducing an on-demand webinar about NBIM's journey with Anthropic and AWS, where NBIM discusses deploying AI and measuring its impact.